Employees at an insurance brokerage keep asking Jonas which model to choose in Claude Desktop, because the list shows them only names. He has been maintaining a wiki page that explains each one, even though the company's gateway already holds a description for every model.

His third-party (3P) deployment discovers its models from the gateway, so an update can take over the wiki's job. Claude Desktop v1.49585.0 (2026-09-08) added each model's description from the gateway to the model picker, the list where users choose a model. The addition applied to 3P deployments that discover models from the gateway. Jonas should move devices to v1.49585.0 or later and review the descriptions on the gateway, since that release put that text in front of users.